The owner of a two-person mobile app studio wants Claude to handle every coding task by the same sequence of checks, whether the task is a one-line fix or a new screen. He is tired of results that depend on what he remembered to ask for that day.

The Scapegoat plugin for Claude contains a component, also named `scapegoat`, that does this. Its listing says the component holds every change to the owner's standard "so the same nitpick is never said twice." It runs each task through eight gates, checkpoints that every task passes, in a set order. The first seven are:

1. mandate
2. evidence
3. precedent
4. proof
5. substance
6. ripples
7. diff

An eighth gate follows diff. Because each task meets the gates in this order, his small fix and his new screen go through the same sequence.